**`inference_data_privacy.safeguards_storage` in Update Workspace**

`safeguards_storage` is a member of `inference_data_privacy` in the Claude API's beta Update Workspace method, which needs the `anthropic-beta` value `efs-2026-10-01` for this field. It decides where the data that Anthropic's safeguards systems retain for the Workspace goes once the change takes effect. `external` sends it to the External Storage that `external_storage_id` names. `internal` means no External Storage: the data goes to Anthropic's storage or, on a cloud provider's platform, to that provider's storage. Organizations with zero data retention must use the Console to change to `internal`. If an existing Workspace can't change to `external`, create a new one with that storage.